The CRM (customer relationship management) feature of the Bonsai plugin for Claude handles client records. Users can add contacts and companies, keep notes, and view the emails, meetings, documents and invoices belonging to each client. Bonsai describes the result as having everything about a client in one place without digging through an inbox. Its suggested request is "Add Alex Rivera at Acme as a contact."